In-house counsel at an acquiring company has a folder of the target's customer contracts and wants the same handful of data points pulled from each, laid out side by side so the team can compare them.

Grid mode of the `diligence-grid` template, from Anthropic's anthropics/claude-for-legal repository, produces that layout. It runs a tabular review over a folder of documents against a column schema, which is the list of data points to extract. The result has one row per document and one column per data point, and every cell is cited back to a verbatim quote from the document it came from.

Underneath, grid mode is the `tabular-review` skill running headless across a fleet of extractor workers. The template's README calls it "The M&A diligence workhorse." It also says each cell is a lead that needs verification, so counsel checks the quotes against the contracts.